**A colleague reviewing our Claude API bill asked whether anyone is "waiting on" each response. What does that have to do with cost?**

They're establishing latency tolerance, which is a standard part of a cost profile. The question for each type of call is whether a user is waiting on every response or whether some of the work can be batched.

It matters because batch processing lowers what you pay without lowering output quality, but it adds latency. A live chat reply has a person waiting for it. A nightly job that summarizes the day's tickets may have nobody waiting, which makes it a batch candidate. Go through your call sites and sort them this way before ranking cost levers.